**Model ID prefix as the endpoint selector on `bedrock-runtime`**

The prefix of a Claude model ID on Amazon Bedrock's `bedrock-runtime` endpoint decides which endpoint type serves the request. `global.` picks the global endpoint, which routes dynamically to regions with available capacity. A geographic prefix such as `us.` picks a regional endpoint, labeled CRIS, which routes through that geography. Everything after the prefix is the same base model ID:

```text
global.anthropic.claude-opus-4-6-v1   # global endpoint
us.anthropic.claude-opus-4-6-v1       # US regional endpoint
```

Models differ in which endpoint types they offer, so a prefix works only if the model takes it.